A beekeeping-supply shop summarizes customer emails with Claude, and its TypeScript worker builds each HTTP request by hand instead of using the Anthropic SDK. The worker already records its own steps with OpenTelemetry, yet nothing ties those records to the work done on the API side.

The link travels in the request headers. A span is the timed record of one operation, and trace context identifies the trace and span that a request belongs to. Code that reaches the Claude API over raw HTTP, or through some other client, injects the active span's trace context into the headers before sending:

```typescript
new W3CTraceContextPropagator().inject(context.active(), headers, defaultTextMapSetter);
```

Here `headers` is the object that goes out with the request, and `context.active()` supplies the context of the span currently running. The line depends on two packages, `@opentelemetry/core` and `@opentelemetry/api`.